**GoPlus AgentGuard: an overview**

GoPlus AgentGuard is a plugin in the Claude plugin marketplace, listed at claude.com/marketplace/plugins/goplus-agentguard with an "Add to Claude" link. Its listing sums it up in one line: "Security guard for AI agents — blocks malicious skills, prevents data leaks, protects secrets." The line makes three protective claims, one about skills, one about data and one about secrets. All three are the listing's own description of what the plugin does.

The listing's longer description calls the plugin an AI-agent security framework. The framework makes its functions available as MCP (Model Context Protocol) tools, and those tools serve four jobs. The first is scanning skills. The second is looking up and managing a trust registry. The third is evaluating runtime actions against policy. The fourth is simulating Web3 transactions.

Detection rules are the other component that the listing describes. It puts their number at "20+" and says that they cover three areas: dangerous commands, secret exfiltration and risky on-chain actions. Exfiltration means moving data out of a system without authorization, so that category matches the summary line's claims about preventing data leaks and protecting secrets. On-chain actions are actions carried out on a blockchain, which ties the third category to the same subject as the framework's Web3 transaction simulation.